**Can I start a Managed Agents session by just passing a model and a prompt, without setting anything up first?**

No. In Claude Managed Agents, a session is a stateful interaction with an agent, and it cannot exist without one. The agent is a persisted configuration (model, system prompt, tools) that you create first. In the TypeScript SDK that call is `client.beta.agents.create()`, and it returns a reusable, versioned object with an ID. You then call `client.beta.sessions.create()` and pass that ID in the `agent` field, along with an `environment_id` for the template that configures the container. Because the agent is reusable, you don't need a new one for each conversation: many sessions can reference the same agent ID.